To receive Zoom webhooks alongside Server-to-Server OAuth, an integration needs an endpoint that is both public and served over HTTPS. Incoming requests need their signatures verified, and/or Zoom's own verification guidance has to be followed. The handler also has to deal with the URL validation event, `endpoint.url_validation`. All three appear under "Hard Requirements" in a use-case guide from the Zoom plugin for Claude, a partner-built plugin in Anthropic's knowledge-work-plugins repository; the guide is titled "Server-to-Server OAuth With Webhooks."